The next feature for a language-learning app is a conversation partner that remembers each learner's weak vocabulary. Its agent already runs in one container per session, built on an image pinned to `ant` CLI 1.32.0 with no shared key inside.

Claude Managed Agents (beta) offers memory stores for this, and a self-hosted worker has two requirements to check before it can use them. First, the work item's secret, which Anthropic issues for one session, must reach the sandbox. The worker authenticates with it and also needs it to mount memory stores. Second, the version matters. An `ant` CLI worker can run on the secret alone from 1.32.0 onward, but using memory stores that way takes 1.33.0 or later.

The team should rebuild its image with `ant` 1.33.0 or newer and keep forwarding the secret as `ANTHROPIC_WORK_SECRET`.